Release notes for dozens of open-source libraries feed a dependency update summarizer that uses Claude on Microsoft Foundry. Summaries sometimes repeat stale advice from tutorial mirrors, and the developer has been keeping a text file of offending sites with no way to enforce it.

Web domain restrictions turn that file into a rule. On Microsoft Foundry the feature is Available for all models through the Messages API. The developer copies the offending hosts into `blocked_domains` on the `web_search` or `web_fetch` tool in the request, and the tool can never reach them. Using `allowed_domains` instead would confine the tool to the projects' official hosts.

The Messages API is the only API listed for this feature on Microsoft Foundry. Claude Managed Agents, where the feature is in Beta, is not listed there, so the summarizer should be designed around Messages API requests.